A chess-coaching app keeps an inventory spreadsheet with a "hosted on" column for every service it depends on. The developer reaches two rows for Claude Platform on AWS, the Anthropic-operated Claude API billed through AWS Marketplace. One workspace dates from August 2026 and the other from November 2026. Can both rows just say "AWS"?

Only the November one can. Anthropic processes and stores customer content, such as prompts and outputs, on AWS infrastructure. The exception covers workspaces created before September 18, 2026, 00:00 UTC: for those, Anthropic might process and store the content outside AWS. The August row therefore needs that caveat, and the deciding detail is the workspace's creation time.

For how content and metadata are processed and stored, the spreadsheet can link to Anthropic's data use policies at https://www.anthropic.com/legal.